**Can the Chronograph GP plugin for Claude tell me which portfolio companies are missing budget?**

Yes. The component for this is `chronograph-budget-vs-actuals-variance`. Working from Chronograph company metrics, it compares each portfolio company's operating actuals against its budget or plan and computes the variances, meaning the differences between actual and planned figures. It then flags the companies that are off plan. The analysis does not stop at the company level, because the component also rolls the results up to the fund. A general partner (GP) team therefore gets both a company-by-company view and a fund-level view from the same component.